**Our build hostname resolves round-robin to several machines. Is that OK for Claude Desktop SSH remote sessions from Windows?**

Only if every connection from one device reaches the same machine. A Windows device that uses the OpenSSH client doesn't make a single connection for Claude Desktop: it signs in at least twice each time it connects or reconnects, and once more for each terminal. A Windows host needs at least one further sign-in each time.

Those sign-ins stay open together. Whether you spread traffic with round-robin DNS or with a load balancer, configure it to send all connections from a given device to one machine.